Customers of a genealogy service want to ask "how far along are you?" while two long archive searches are underway. In the current build, the main agent is busy relaying notes between helpers and can't respond.

Dynamic workflows in Claude Managed Agents (beta, header `managed-agents-2026-04-01`) take that relaying away. The agent writes a program that orchestrates other agents, and context and results move from agent to agent programmatically, with no direct involvement from Claude. The main session thread stays free to talk with the customer and to report on one running workflow or several.

The trade-off is follow-up. A run's threads can't receive further messages from the agent, and the server archives each one by the end of the run. A subagent's thread, in contrast, stays available until you archive it. Workflows come with the `multiagent_20261001` type, which isn't available on Amazon Bedrock.